A data analyst at a large company spends part of every week answering small questions for other teams. They ask her because they don't know which screen holds the answer and can't write a query themselves. She wants them to be able to look things up in Insider One on their own.

Insider MCP, the connection offered through the Insider One plugin in the Claude marketplace, is aimed at this gap. The marketplace listing says it is designed for enterprise use and names three things teams can do with it: explore data, retrieve insights and query platform objects. By the listing's account, they can do all three "without navigating dashboards or writing custom queries." Her colleagues would phrase their questions in natural language instead, and the access they get to Insider CDP and APIs is read-only.